**`defer_loading` and the 10K schema token threshold**

`defer_loading` works with tool search on the Claude API, and the pair is the cost lever for applications that have many tools or heavy tool schemas (the definitions that describe each tool to the model). Whether it pays depends on size. Below roughly 10K schema tokens, the search step is plain overhead, and the feature should be skipped. The figure is approximate and refers to schema tokens, not to the number of tools.